Lukas tries to send his bot into a locked session, and the log says only that a password is required. The Linux Video SDK session-join example in the Zoom plugin, kept in the anthropics/knowledge-work-plugins repository, explains why nothing further happens. Its callbacks `onSessionNeedPassword` and `onSessionPasswordWrong` each receive an `IZoomVideoSDKPasswordHandler* handler`, but the example only logs the event, and the calls that act on it are commented out.

```cpp
void BotDelegate::onSessionNeedPassword(IZoomVideoSDKPasswordHandler* handler) {
    printf("[EVENT] Session requires password\n");
    // Provide password if available
    // handler->inputSessionPassword("password");
    // Or leave without password
    // handler->leaveSessionIgnorePassword();
}
```

Lukas has two choices. He can supply the password with `handler->inputSessionPassword(...)`, or leave with `handler->leaveSessionIgnorePassword()`. The same two calls appear in `onSessionPasswordWrong`, where the first retries with the correct password. He uncomments whichever suits his bot and replaces the placeholder string.